The week after his company installed a proxy that decrypts and re-signs web traffic, network engineer Sunil gets tickets from Windows users whose company plugins won't load. The screenshots all show `CRYPT_E_NO_REVOCATION_CHECK (0x80092012)`.

Claude Desktop on 3P shows this in the **Plugins** page banner when it fails to load a git plugin marketplace, a repository holding the `marketplace.json` catalog. On Windows, it means git couldn't check whether a certificate has been revoked. One possible cause is a TLS-inspecting proxy that issued the server's certificate without a certificate revocation list (CRL) address.

Since Sunil controls the proxy, he can have it issue certificates with a CRL address that devices can reach, and users then click **Retry** in the banner. The alternative is per device: an administrator sets `sslBackend` to `schannel` and `schannelCheckRevoke` to `best-effort` for that server with `git config --system`.